**Pull request: update the frontend QA agent's prompt for Claude Opus 5**

*What the agent does.* It reviews frontend diffs and compares rendered pages with mockup images.

*Why the change is small.* Claude Opus 5 performs well out of the box on Claude Opus 4.8 prompts, so most of the text stays. Three passages change.

**1. Review wording.**

```diff
- Be conservative. Only report high-severity issues.
+ Report every issue you find.
```

Claude Opus 5 might take the removed lines literally and report less. The agent now reports everything, and a separate pass filters the list before comments are posted.

**2. Vision workaround.**

```diff
- Describe each mockup in words, region by region, before comparing it.
```

That step was tuned for an earlier model. Claude Opus 5 is strong on UI and frontend visual replication and on charts, documents and diagrams, so the workaround might be unnecessary. Please re-validate against our mockup test set before merging. The agent keeps its tools for iteratively analyzing, cropping and visually verifying, which give the strongest vision performance and cost less than relying on thinking alone.

**3. Narration.**

```diff
+ Before your first tool call, say in one sentence what you're about to do. While working, give a brief update only when you find something important or change direction. When you finish, lead with the outcome: your first sentence should answer "what happened" or "what did you find," with supporting detail after it for readers who want it.
```

This addition tunes down the running commentary that Claude Opus 5 readily produces during agentic work.

*Still to do.* The effort value, which sets how much the model thinks, was carried over from Claude Opus 4.8. It needs a fresh sweep across effort levels on our own evals.